# Runbook: replacing a static gateway key with Microsoft Entra ID tokens in self-hosted Claude Managed Agents

Use this procedure when a self-hosted Claude Managed Agents server reaches its model gateway with one long-lived key and you want it to use its Azure identity instead. Everything here assumes `inference.provider: gateway`, the only provider under which these settings apply.

**Starting point.** The required `inference.credentials.supplier` says where the gateway's credential comes from. It is `env` now, so `inference.credentials.env.var` is required too. That setting holds the name of an environment variable, and the key itself stays out of the file.

```yaml
inference:
  credentials:
    supplier: env
    env:
      var: GATEWAY_KEY
    send_as:
      header: x-gateway-key
```

Because the header isn't `Authorization`, no scheme word precedes the key by default.

**Steps.**

1. Get the application ID URI or the application ID of your gateway's app registration.
2. Change the supplier to `azure`, which means Microsoft Entra ID tokens issued to the server's own Azure identity.
3. Set `inference.credentials.azure.scope`, which `azure` requires, to that URI or ID followed by `/.default`.
4. If the gateway reads bearer tokens from `Authorization`, delete the `send_as` block. The defaults are then the header `Authorization` and the scheme `Bearer`.
5. Keep `inference.gateway.url`, `inference.gateway.format`, and `inference.gateway.model_map` in place. All three remain required, and none has a default.
6. Restart the servers and check that they started.

```yaml
inference:
  credentials:
    supplier: azure
    azure:
      scope: <application-id>/.default
```

A third supplier, `oauth_exchange`, provides short-lived tokens and has its own group of settings.